An approval gate means nothing if the form reaches the next skill already approved by its own author. On that reasoning, an RFQ intake form bound for `quote-build` is never emitted as `confirmed` or `declined`. Those two states are set by an estimator alone, whose identity and time of decision are captured on the form. Claude is told to emit nothing but `bid_decision_state: draft`. The instruction comes from `customer-inquiry-intake`, a skill in Anthropic's Claude for Manufacturing plugin.